**Q: What is `organization_binding_mismatch`?**

It is the reason reported when a thinking block was dropped because it came from a different account. Thinking blocks from Claude Fable 5.2 and Claude Mythos 5.2 are account-bound: they work only in the account that produced them or in an account linked to it. When any other account sends one, the API removes the block before the model receives it, and the request still succeeds.

The report is opt-in and in beta. On the Claude API and Claude Models on Google Cloud (Google managed), send this beta header:

```text
thinking-binding-controls-2026-08-01
```

The response then lists every dropped block in `input_transformations`, each with `reason: "organization_binding_mismatch"`.